**A chargeback total that looks 100 times too large**

When figures from a Usage and Cost Analytics API report with chat and session tags seem a hundredfold higher than expected, the unit is a likely cause. The report, a beta for eligible Claude Enterprise organizations, states amounts in cents, so treating them as dollars inflates each one. In Python, the cents figure for a row returned by `client.beta.organization.analytics.cost.list` is `row.cost.amount`:

```python
print(f"{row.cost.amount} cents")
```